Friday's ticket at a real-time captioning company reads: "Connect our Google Cloud project to an Anthropic org, fix details later." The product is resold to event organizers, some of whom are offered zero data retention (ZDR), and it runs on Claude Models on Google Cloud (Google managed).

The connection is the link needed for user profiles, the Claude Platform feature that attributes requests to end customers. "Fix later" is a poor plan here, since you can't unlink an account or project from an Anthropic organization yourself.

Two steps belong ahead of the ticket. First, choose the organization carefully; if the event organizers are also served on the Claude API, it is the organization serving them there. Second, because ZDR is offered to end customers, plan how to separate traffic with the Anthropic account team before linking anything. The same caution covers AWS accounts used with Amazon Bedrock.